**Adaptive thinking and extended thinking defined**

Adaptive thinking leaves the amount of thinking to the Claude model, with effort as the steering control. Extended thinking is the manual mode based on `budget_tokens`, found on earlier models. Among current models, Claude Fable 5.2, Claude Opus 5.6, and Claude Sonnet 5.6 are listed as "Adaptive (always on)". Claude Haiku 5.5 is listed as "Adaptive", without the "always on" qualifier.